**Q: As a math coach, I've seen plenty of generated items drift off grade level. What does Anthropic's check-for-understanding skill require on rigor and number choice?**

The cross-cutting checklist of the `k12-check-for-understanding` skill sets three conditions. An item's labeled rigor must match the standard. Its format must follow the skill's rigor table. Its numbers and representations must respect both the grade's range and the constraints of the confirmed learning component, which is the single idea within the standard that the teacher agreed to focus on. Grade matters enough that the skill has Claude ask for it when it isn't stated or inferable, because the standard decides number values, representations, and what counts as on-grade.